Lucas keeps personal scripts in a folder that isn't a git repository, and he wrote the `.claude/settings.local.json` there himself. On Claude Code v2.1.198, his allow rules are ignored with the warning `this workspace has not been trusted`, even though nobody else supplied the file.

His version explains it. Claude Code 2.1.196 through 2.1.199 treated a user's own `.claude/settings.local.json` as repository-supplied when started outside a git repository or in the home directory. When the message names that file in such a workspace, the fix is to update to v2.1.200 or later.

One condition applies. On v2.1.207 and later, an update alone isn't enough outside a git repository if the folder hasn't been trusted. If Lucas lands on one of those versions, he also runs `claude` in the folder and accepts the trust dialog.